A teaching assistant named Kwame wrote a grading helper that stores student essays as files through the Claude API. He tries to remove an old essay and starts typing its name, `essay-final.pdf`, into the URL, then wonders what the request really expects.

Delete File, an endpoint of the Files API in the Claude API's beta reference, identifies its target by ID. The request `DELETE /v1/files/{file_id}` has exactly one path parameter, `file_id`. A path parameter is a value written into the URL itself, and this one is a string containing the ID of the File. An ID looks like `file_011CNha8iCJcU1wXNR6q4V8w`, so Kwame's URL should read:

```
https://api.anthropic.com/v1/files/file_011CNha8iCJcU1wXNR6q4V8w
```

He changes his helper to keep each essay's file ID beside the student's name, and passes that ID whenever he deletes.